**Defining hooks inside a Claude Code skill**

A skill can carry its own hook definitions, organized by event. Each event name, `PreToolUse` for example, serves as a key in a YAML map, with the definitions for that event under it. The map is the value of the `hooks` field, placed between the `---` markers at the top of `SKILL.md`. A skill does not need this field, and Claude Code accepts it for skills at any level, including plugin skills.